**Which MCP protocol version do claude.ai connectors use in Claude Code, and can I turn off the newer negotiation?**

On installs that fetch no flags, Claude Code 2.1.295 (October 8, 2026) changed claude.ai connectors to negotiate MCP (Model Context Protocol) version 2026-07-28 by default. You can opt out by setting this:

```
MCP_PROTOCOL_NEGOTIATION=legacy
```

Mind the scope of the change: it concerned claude.ai connectors, and the new default was for installs that fetch no flags. If a connector behaves differently on such an install after the update, the `legacy` value is the opt-out to try.